**Decision guide: choosing a skill for content planning in Keyword Research Skills - Automations.app**

This guide concerns a plugin in the Claude marketplace that Automations.app makes. It appears under Marketing, APIs and Websites with the Verified developer tier, a label for plugins from developers whose identity has been verified by Anthropic. Each planning question below matches one skill, as the plugin's listing describes it.

**"Competitors rank for this topic and we have no page. Should we write one?"**
Choose `content-gap-analysis`. Working from competitor rankings and first-party coverage (the content a site already has), it finds credible gaps. It serves to separate related topics that lack a page from topics that are worth ignoring.

**"We have many similar queries. Is that one page or several?"**
Choose `keyword-clustering`. Keyword variants are grouped according to user intent and to overlapping organic URLs, that is, unpaid search results that the variants have in common. The grouping supports the decision on which queries can share a page and which call for pages of their own.

**"Which of these topics can we realistically rank for?"**
Choose `keyword-difficulty`. It judges ranking feasibility from two kinds of evidence together: vendor keyword difficulty and local evidence from SERPs, or search engine results pages. The listing points to it for comparing attainable topics without mixing provider scales.